**Deploying the Claude Code gateway outside the US**

A team placing Claude apps gateway in a non-US AWS region cannot follow the AWS example unmodified. The example's IAM policy grants `us.anthropic.*` ARNs, and the gateway's built-in model catalog points to those US inference profiles on Amazon Bedrock, which is why the walkthrough assumes a US region serving the required Claude models. Elsewhere, the policy's ARN prefix has to be edited for the local geography, and that geography's inference-profile IDs have to be listed in a `models:` block.